A startup founder has followed a tutorial and now has a working search over a sample report. Encouraged by the result, he plans to point the same code at his customers' real questions next week and consider the job finished.

His code follows the five-step retrieval-augmented generation (RAG) implementation, written in Python, from the Claude Academy course "Claude with Google Cloud's Vertex AI". It chunks a document by section, creates an embedding (a numerical vector of meaning) for each chunk, stores the embeddings in a vector database, embeds the user's query, and searches for the most relevant chunks.

That sequence covers the core RAG workflow, but it is a basic approach. In real-world applications there can be scenarios where it doesn't work as expected, and the course goes on to explore refinements in later material. He should plan for improvements beyond these five steps.